A travel planner written in C# already shows where Claude's answers came from when the material is a PDF brochure. The developer now adds search hits, copies the method name used for PDF references, and edits its ending. The compiler reports that no such method exists.

The missing piece is one letter. In the Anthropic C# SDK, each citation in `TextBlock.Citations` is a `TextCitation` union with one accessor per location type, and the names follow two spellings. Three accessors use the singular `Citation`:

- `TryPickCitationCharLocation` covers plain text documents.
- `TryPickCitationPageLocation` covers PDFs.
- `TryPickCitationContentBlockLocation` covers custom content documents.

The two accessors related to search use the plural `Citations`: `TryPickCitationsSearchResultLocation` and `TryPickCitationsWebSearchResultLocation`. For the planner's search_result blocks, the correct call is `TryPickCitationsSearchResultLocation`. A switch on `.Value` meets the same plural in the type name `CitationsSearchResultLocation`.